Slack's IDs for one workspace and one channel are all that a developer at a marina booking service has on hand. She wants Terraform to control Claude's settings at both levels and wonders whether those IDs are enough.

In the `anthropics/anthropic` provider, the two Claude Tag resources that hold settings are identified differently (Claude Tag's API is a beta for Claude Enterprise organizations):

- `anthropic_beta_claude_tag_slack_channel` manages a channel's setup, settings and removal. It takes Slack's own workspace and channel IDs in `slack`, so her IDs work as they are.
- `anthropic_beta_claude_tag_slack_workspace` manages a Slack workspace's settings. It takes a Claude Tag ID that starts with `slws_` in `id`.

She can look up the missing ID. The data source for one workspace accepts `find_one_by`, which finds the `slws_` ID from Slack's own IDs. On the data source for one channel, the same argument finds an `slch_` ID.